`anthropic_beta_rbac_group` is a data source in the Anthropic Terraform provider that reads an RBAC (role-based access control) Group. Its schema has a single required argument:

```
rbac_group_id (String)
```

That argument is the ID of the RBAC Group to read. The provider, which manages an Anthropic organization and Claude Managed Agents resources as code, is public beta pre-release software, and Anthropic notes that there may be breaking changes that require updates to a configuration.